Zero credits and roughly 10 seconds is what it takes to put a new brand into QuickDesign's Spy Brands competitor ad library. No credits are charged because the work is a Meta API call made on the server, and the delay comes from a Meta Ad Library scrape that holds up the response. A single stderr line about "fetching first ads" covers the pause, auto mode included. The command is `quickdesign spy add <facebook-input> --human`, part of `@quickdesign/cli`, the QuickDesign CLI whose plugin lives in the anthropics/claude-plugins-community repository.